A Messages API call that looks valid in application code can still reach Claude Sonnet 5.6 with settings the model refuses, if something in between adjusts the request. The risk arises when that middle layer picks its adjustments from the model ID and its installed release doesn't recognize the ID for Claude Sonnet 5.6. The remedy is to run a release that does recognize it. This applies to any framework or gateway in the setup that adapts requests by model ID.